**Q: My Claude Managed Agents session is still running, and a dream just produced a nicer memory store. I figured I could point the live session at the new store. Correct?**

A: That isn't possible. In Claude Managed Agents, memory stores attach at session-create time, and there is no in-place swap on a running session. A memory store is a persistent filesystem that the agent reads and writes across sessions, and a dream is a batch job that writes a new one from an existing store and past transcripts. To "replace" the old store with the dream's output, create the next session pointing at the new store instead of the old one. Anthropic's "Agents that remember" workshop does this by passing the output store's ID, `$MEM_OUT`, where it previously passed `$MEM`.